The `retry-after` header drives the automatic retries that Anthropic's SDKs perform when Claude fast mode (`speed: "fast"`) returns a `429` error. By default the SDK tries again up to two times, and before each new attempt it pauses for the delay that the header specifies. Fast mode rate limits replenish tokens continuously, so the delay is typically short. Requests succeed once capacity is available.